**Planning to enable Send file content in Inference hooks, but our server caps request body size. Is that a risk?**

Yes. Inference hooks (Claude Enterprise) treat an HTTP `413` from your AI security server as a failure. With **Send file content** on for file checks, which are in beta, a server that refuses large request bodies can fail again and again on large uploads. That can trip the circuit breaker, the safeguard that stops enforcement after sustained server failures. Both prompts and files then fail or go uninspected, depending on your **Failure handling** setting.

The preferred fix is to make the server accept the full request size. If it can't, lower **Largest file size (MB)** so that file frames stay under what the server accepts.